**Q: I keep swapping tools and sub-agents in the agent-sdk-workshop Chief of Staff exercise, figuring that's where the gains are. Am I focusing on the right thing?**

Component selection is worth trying, but the Chief of Staff breakout in Anthropic's agent-sdk-workshop says most of the improvement comes from the system prompt. Both live in `config.py`, so shift your attention to the prompt. The iteration loop is short: edit the prompt, run the agent, read the output, and edit the prompt again. Run the agent after each change. Suggested prompt edits include a required structure for briefings, a guardrail on how board emails are routed, and a rule about which document to lead with.